**Q: I've been writing my own cleanup function that rewrites JSON schemas before each Claude API call. Before I port it to our PHP worker, is there something built in?**

Check the structured outputs SDK helpers first. Structured outputs make Claude's response follow a JSON schema sent in `output_config.format`, and the Claude SDKs can transform a schema for that use. Anthropic's SDK helpers guide describes how the transformation works and which options the Java, PHP, and Ruby SDKs offer. The Rust SDK gives a concrete example: `anthropic::json_schema::transform()` moves constraints the API doesn't support into field descriptions.

A raw schema sent without a helper still needs manual preparation. Every object needs `additionalProperties` set to `false`, unsupported features must go because they return a 400 error, and keywords outside JSON Schema, such as OpenAPI's `nullable`, should be removed.